Examples in a Claude ticket classification prompt pair a sample request with the summary and intent expected for it. The technique is known as few-shot prompting. It illustrates how the output should be formatted, and that improves accuracy and consistency. Anthropic's example prompt includes a sample request from a customer who had fiber internet installed and asks where to send a positive review, followed by this output:

```
<summary>The user seeks information in order to leave positive feedback.</summary>
<intent>Support, Feedback, Complaint</intent>
```